**The capture-channel pattern in Claude Tag**

A capture channel is a single Slack channel where a user forwards messages and ideas as they turn up. The pattern suits planning inputs that arrive over a month rather than in one sitting. When the document is needed, the user asks Claude Tag for a synthesis of what has accumulated:

```text
@Claude go through everything posted in this channel this month and synthesize it into an outline for the planning doc.
```